**Counsel already read Anthropic's BAA. Can any engineer skip the downloads and click accept in the Claude Console?**

No, for two reasons. First, the self-serve HIPAA flow in the Claude Console is sequential: you download the Business Associate Agreement (BAA) and the HIPAA Implementation Guide, and each step becomes available only after you download the prior document. Second, the person who accepts must do so as an authorized legal representative of your organization.

The download matters because your enablement is bound to the exact BAA version that was downloaded, so check that it matches what counsel reviewed. Acceptance can't be undone either. After HIPAA readiness is enabled for the organization, the configuration is permanent and an administrator can't disable it.